Giving later responses more room than the first one is a one-line change in a Go tool loop on the Claude API. With the beta tool runner, the new value is written after one step returns and before the next begins, and the following request uses it:

```go
runner.Params.MaxTokens = 2048
```

Each step is a call to `runner.NextMessage(ctx)`. The surrounding `for` loop should inspect the `err` value from that call and leave the loop once a `nil` message comes back, since that means the conversation has ended.